# How to carry a customized Docker Compose deployment of self-hosted Claude Managed Agents to a new release

This procedure is for teams that run self-hosted Claude Managed Agents on Docker Compose and have added agent identity, a separate database role for migrations, or both. Teams without access to the self-hosted product request it from their Anthropic account team. A member of a Claude Console organization that already has access signs in to the Claude Console and switches to that organization.

Unless a special case says otherwise, do the extra upgrade work while the old release is still running, and edit settings only in the new release's files. Both tasks below come back on every upgrade.

## Move the signing key

The `agent-identity` directory holds the key that signs agent tokens.

1. Copy the directory into the new Compose directory with `cp -a`. Replace the two placeholder paths with your own:

   ```bash
   cp -a <old-compose-dir>/agent-identity <new-compose-dir>/
   ```

2. Put `sudo` in front of the command if root owns the directory.
3. Open the new `docker-compose.yml` and make your `volumes:` edit for agent identity again.

## Grant privileges on new tables

When migrations run under their own database role, the servers still need privileges on the new tables, and they can't start without them.

1. Open the new `compose.config.yaml`.
2. Set `store.migrate_grant_to` to the role that your servers use. The value is the servers' role, not the migration role.

Kubernetes deployments have the same requirement under a different name. There, the setting is `migrate.grantTo` in the server values file.